An analyst might ask for a financial analysis that stays strictly within its brief one day, then hand over a tangled, many-stranded request and ask what should happen next. The first job needs professional-grade output and instruction following, as do slides, documents, and spreadsheets; the second needs skill at navigating ambiguity. Claude Fable 5 improves on Claude Opus 4.8 in both enterprise workflows and ambiguity handling.